**Q: Discord plugin installed, token configured. What's the exact startup sequence to get messages into my Claude Code session?**

Restart with the channel flag, then reconnect the MCP server. A channel, in research preview in Claude Code, is an MCP server that pushes events into a running session, and the Discord plugin provides one.

Exit Claude Code and start it again like this:

```bash
claude --channels plugin:discord@claude-plugins-official
```

At the Claude Code prompt, reconnect the plugin's MCP server so that it starts with your token:

```
/mcp reconnect plugin:discord:discord
```

You see `Reconnected to plugin:discord:discord` when it starts. Messages only arrive while this session is open. The next step is pairing, which begins when you DM your bot on Discord and receive a pairing code.